**Do I have to be a Workspace Admin to create a Claude API key for my team's workspace? I'm only a Workspace Limited Developer.**

Your role is enough. In a given workspace, a Workspace Developer, Workspace Limited Developer, or Workspace Admin can create a personal key scoped to that workspace, and the same three roles can create a legacy workspace key. Organization admins qualify everywhere, because they hold the Workspace Admin role in every workspace.

For personal keys scoped to one workspace there is one more group: organization developers who are members of that workspace. These permissions assume that an organization admin hasn't turned off key creation on the Claude Console's Security page.